**How to keep a local cache of Managed Agents resources fresh (Python)**

A service that caches Claude Managed Agents resources can refresh and evict entries from webhooks. Each webhook's `data.type` starts with one of eight resource prefixes: `session`, `vault`, `vault_credential`, `agent`, `deployment`, `deployment_run`, `environment` or `memory_store`.

1. **Refetch on updates.** Only four types end in `.updated`: `session.updated`, `agent.updated`, `deployment.updated` and `environment.updated`.
2. **Evict on deletions without fetching.** After `agent.deleted`, `deployment.deleted`, `environment.deleted`, `vault.deleted` or `memory_store.deleted`, no object exists to retrieve, so the event is the final word. An environment or memory store that was archived earlier still sends its `.deleted` event when it is deleted, so archived cache entries need eviction too.
3. **Handle child records per parent.** A vault deletion brings one `vault_credential.deleted` for each credential in the vault. A memory store deletion removes its memories and versions with no per-memory events, so the handler for `memory_store.deleted` clears them all itself.
4. **Cover all four credential events.** They are `vault_credential.created`, `vault_credential.archived` (direct or through vault archival), `vault_credential.deleted` (direct or through vault deletion) and `vault_credential.refresh_failed` (an MCP OAuth credential failed to refresh).

In this Python SDK fragment, `raw_body`, `headers` and `cache` belong to the application:

```python
event = client.beta.webhooks.unwrap(raw_body, headers=headers)
data = event.data
match data.type:
    case "session.updated":
        session = client.beta.sessions.retrieve(data.session_id)
        cache.put(data.session_id, session)
    case "vault_credential.deleted":
        cache.evict(data.vault_credential_id)  # nothing left to fetch
    case "vault_credential.refresh_failed":
        cache.flag(data.vault_credential_id)
```

Delivery is not guaranteed to follow occurrence order, and an event is dropped after its last failed attempt, so the cache also needs periodic reconciliation by listing or fetching resources.